For a short break from Claude answering comments on its own, Claude Code offers a pause that ends by itself as soon as you send another message. It affects all artifacts (pages published from a session to claude.ai) that the current session watches for comments, a feature of v2.1.228 and later, so it can't be aimed at just one. Make sure the session is idle and the prompt is empty, then press Ctrl+C a single time.